**`allowedPluginMcpServers` in Claude Desktop on 3P**

`allowedPluginMcpServers` is a managed-configuration key of Claude Desktop on 3P, the third-party deployment of the app, available since version 2.2553.0. Its value is an array of objects, each holding a URL pattern. The patterns name the remote MCP (Model Context Protocol) servers that user-installed plugins and marketplace plugins can connect. An empty array allows no servers, while an unset key places no limit on them. Claude Code managed settings usually win over this key without `parentSettingsBehavior: merge`.

```json
{"allowedPluginMcpServers": [{"serverUrl": "https://*.example.com/*"}]}
```